Direct query mode of the ai-governance-legal policy-monitor skill (anthropics/claude-for-legal) starts from a user's description of a proposed AI practice:

```
/ai-governance-legal:policy-monitor "We want to use AI to automatically flag expense reports for review"
```

Claude is told to extract the AI system introduced, what it does (assistive, automated decisions, content generation), whom it affects, the vendor or model, whether there is human review, whether affected parties are told AI is involved, and any unexpected data flowing to a vendor. A vague description gets one clarifying question, not a long intake, because this mode should be fast.